Ingrid runs a one-person translation business and keeps her website's code on GitHub. She has an Anthropic API key on her clipboard and knows it shouldn't go in the workflow file, but she doesn't know where else to put it.

It belongs in a repository secret. The README of the Claude Code Base Action, the GitHub Action that runs Claude Code in workflows, warns never to commit API keys to a repository and lists these steps:

1. Go to the repository's Settings.
2. Navigate to "Secrets and variables" → "Actions".
3. Click "New repository secret".
4. Name it `ANTHROPIC_API_KEY`.
5. Paste the API key as the value.

Her workflow then refers to the secret by name:

```yaml
anthropic_api_key: ${{ secrets.ANTHROPIC_API_KEY }}
```

The name after `secrets.` matches the one that she entered in step 4.